**`ShowOnboardingRolePickerOutput` (TypeScript Agent SDK)**

`ShowOnboardingRolePickerOutput` is the result type of the `ShowOnboardingRolePicker` tool in the TypeScript Agent SDK (`@anthropic-ai/claude-agent-sdk`). It reports what the user did with the role picker, using two optional fields. `role` holds the selection when the user picked a role chip or typed a role. `dismissed` is `true` when the user closed the picker. If neither field is present and the object is empty, the user approved the call but chose no role.

```typescript
type ShowOnboardingRolePickerOutput = {
  role?: string;
  dismissed?: boolean;
};
```